**Checking one project's tags, then correcting them**

An administrator who suspects that a Claude project is tagged wrongly can look first and fix second. Looking means a `GET` request to `/projects/{claude_project_id}/tags`, the Admin API endpoint called Get Project Tags. Fixing means a `POST` request to that same path, which is Update Project Tags. The path goes after `https://api.anthropic.com/v1/organizations/apps`. Because project tags are a beta feature, the calls use the beta header `ce-project-tags-2026-10-09`.